A team whose work is spread over GitHub or GitLab, Slack or Microsoft Teams, Jira or Linear, and Confluence, Notion or Google Drive, along with Sentry and Datadog, has its context in many places. All of these services appear among the connections named by Unblocked, a plugin on the Claude marketplace that gathers context for coding agents. Its listing indicates that further connections exist beyond the ones it names.